**`search_result` and message roles**

A `search_result` block, which hands Claude text to cite under a given source and title, is tied to the user role in the Claude Messages API. It has two valid positions: directly in a user message's content, or nested in a `tool_result`, which itself travels in a user message. An assistant message containing search results is rejected. Managed Agents is narrower and accepts the block only in tool results, such as a `user.custom_tool_result` event.